**I've run allowlists before, and empty usually means nobody. So an empty `allowFrom` inside an iMessage group entry blocks every member?**

It works the other way here. In a group entry of the `access.json` used by the iMessage plugin for Claude Code, an empty `allowFrom` array means that any member of that group can trigger the assistant. Their messages are still subject to `requireMention`, so when that setting is `true`, a message must also match one of the `mentionPatterns` regexes.

Listing handle addresses (phone numbers or Apple ID emails) in the per-group array restricts triggers to those senders:

```jsonc
"iMessage;+;chat123456789012345678": {
  "requireMention": true,
  "allowFrom": ["+15551234567", "friend@icloud.com"]
}
```

The `--allow addr1,addr2` flag on `/imessage:access group add` sets this kind of restriction.